A team lead drafting overnight coverage needs to sort problems into those that justify a 3 a.m. call and those that can wait. The fictional `ONCALL.md` in anthropics/oncall-kit's run1-webshop example uses three severity norms.

A **page** goes out at any hour when checkout is down or degraded for real users now, which the example ties to any row of its paging table. A **business-hours ping** covers things like a single-processor oddity while failover is healthy, or trends that are elevated but still under threshold. A **morning log line** takes everything else.

For the lead's question, this means one payment processor acting strangely with failover working would wait for business hours, while real shoppers hitting a degraded checkout would trigger a page regardless of the time.